**Values of `thinking` are interpreted per model**

Each value of the Claude API's `thinking` field has its effect defined for each model separately. The field configures thinking on a request, but Claude Platform specifies what a given model does with a given value, so the value alone does not settle the outcome. Two models that receive an identical setting are not guaranteed to treat it alike. To predict the result, a developer needs both pieces of information: the value being sent and the model receiving it.